A chief information security officer is drafting criteria for piloting an AI code scanner and wants to know what earlier adopters cared about most. When Claude Security entered public beta, Anthropic reported three lessons from the previous two months of its production use across hundreds of enterprises. First, detection quality is paramount: teams said high-confidence findings are what really accelerate security work. Second, time from scan to fix is the metric that matters; several teams went from scan to applied patch in a single sitting, instead of days of back-and-forth between security and engineering teams. Third, teams want ongoing coverage, not one-off audits, which led Anthropic to add the option to schedule scans. She could turn these into three pilot measures: finding quality, time to fix, and regularity of coverage.